**Can I run validate-store from my laptop?**

Only if that is where the server runs. The `validate-store` command, which tests the secret manager setup of a self-hosted Claude Managed Agents server, should be run in the server's location and with the server's environment. For a server on a host:

```bash
./cma-server validate-store -config /etc/cma-server/config.yaml
```

With Docker Compose, execute it inside the server's container:

```bash
docker compose exec cma-server /opt/cma-server/bin/linux_amd64/cma-server validate-store -config /etc/cma-server/config.yaml
```

Arm machines need `linux_arm64` in that path in place of `linux_amd64`. On Kubernetes, run the same command as a Job that uses the server's service account. Whichever way you deploy, a passing run prints a final line that says `pass` and returns exit code `0`.